A florist's app sends buyers to an externally hosted payment page. The developer's first draft asks the chat assistant to repeat the payment link in its reply, and he would prefer that the link not depend on generated text.

The shopping agent in Claude for commerce, an open-source reference blueprint for commerce agents on Claude, treats checkout as a hand-off. Checkout stages a summary, and the customer confirms that summary in your app. When you use a hosted checkout, your back end returns its URL and the host renders it without passing it through the model.

For the florist, the sequence runs like this: the agent fills the cart with a bouquet, checkout stages the summary for confirmation, the back end supplies the hosted checkout URL, and the host displays it. No method on the agent's backend interface places an order or moves money. The code is at https://github.com/anthropics/commerce-agents.